The Claude for Financial Advisors disclosure warns that outputs are generated by AI and may contain errors, omissions, inaccuracies, or incomplete or outdated information. Outputs must be independently reviewed and may not be the sole basis for any investment, trading, lending, underwriting, compliance, supervisory or customer-related decision. It also states that no output constitutes professional advice, a recommendation, suitability or fiduciary determination, a credit or underwriting decision, or an offer or solicitation.